**Briefing: rules that hold throughout a code-migration run**

**Subject.** The `code-migration` skill, found at `skill/SKILL.md` in Anthropic's repository anthropics/code-migration-kit-with-claude-code, orchestrates large language migrations in phases. Some of its rules apply in every phase.

**Required reading.** Before acting, Claude is told to read two kit files. `README.md` lays out the process, and `CLAUDE.md` holds the standing rules. Whoever installs the skill fills in the `[kit path]` placeholder that points to them.

**Standing rules.** These override convenience. Queues are kept on disk. A sign-off gate ends a workflow. Inside loops the rulebook is read-only. Reviewers are adversarial and separate.

**Repeated failures.** The skill states: "A failure seen three times is a rule bug". At that point the instruction is to stop fixing individual instances, queue the amendment and propose regenerating the slice. The amendment is queued, which fits the rule that a running loop cannot write to the rulebook.

**Reporting.** Progress goes to the human as burndown numbers, not as prose. The numbers come from this command:

```
queue_runner.mjs status
```

**Recommendations at gates.** Continuing is never the only allowed answer. "Don't migrate" and "stop here" both count as valid recommendations at every gate.

**The last phase.** Gates continue past Step 6 (match behavior). When its done-gate has passed and both counts are documented, `prompts/06-post-parity.md` runs. It collects the port markers, divides them into fix-now and document-and-close, and ships each fix as an individual flagged change backed by a parity re-run, before ending at its own gate.